**Q: Two IDs in the create-credential response. Which is which?**

Look at the field names and prefixes. When you create a vault credential with the Claude API's Managed Agents beta (`POST /v1/vaults/{vault_id}/credentials`), the returned object's `id` is the credential's own unique ID, and it begins with `vcrd_`, as in `vcrd_011CZkZEMt8gZan2iYPQfSkw`. The `vault_id` field identifies the vault that the credential belongs to; a sample vault ID is `vlt_011CZkZDLs7fYzm1hXNPeRjv`, which starts with `vlt_`.

The object also labels itself with a top-level `"type": "vault_credential"`. That top-level `type` is separate from the `type` nested inside `auth`, which names the kind of authentication, such as `static_bearer`.